**Q: One of my agents in `/workflows` suddenly has `(retry 1)` after its name. Should I be doing something about that?**

You don't need to act. In a Claude Code dynamic workflow, an agent whose output stops arriving for long enough is automatically started over from the same prompt. The `(retry 1)` suffix on its name marks that restart, and its detail shows `attempt 2 (stalled)`. One thing to keep in mind is that the restart doesn't roll anything back: files the stalled attempt already changed stay changed. An agent restarts at most five times, and if the sixth attempt stalls too, its `agent()` call fails.